Three panelists record a weekly sports discussion in a custom web video room, and their producer, Tomás, wants to push the conversation out live. He already holds a stream address and a key for the destination.

Those two values are what the Zoom Video SDK for Web asks for. Its `LiveStreamClient`, one of the feature clients below the singleton `VideoClient`, has two listed methods in the API reference that ships with the partner-built Zoom plugin in anthropics/knowledge-work-plugins. `startLiveStream(url, key)` starts streaming and takes the URL first and the key second. `stopLiveStream()` stops streaming and takes no parameters. Each returns `ExecutedResult`.

Assuming `liveStreamClient` holds a `LiveStreamClient`, the "go live" and "end stream" buttons on Tomás's control panel call these lines:

```typescript
// go live
liveStreamClient.startLiveStream(url, key);

// end the stream
liveStreamClient.stopLiveStream();
```